Marcus protects his engineering firm's Model Context Protocol (MCP) servers with Keycloak. He wants colleagues to stop approving each server separately and to let the company's identity provider vouch for them.

The MCP Enterprise-Managed Authorization extension does that: the identity provider issues an ID-JAG (Identity Assertion JWT Authorization Grant), and the server's authorization server accepts it and returns an access token. Keycloak can play the accepting role since version 26.7.0, behind the `identity-assertion-jwt` feature flag. Marcus needs 26.7.0 or later with that flag enabled.

Two cautions apply. The support is Experimental, which is the vendor's pre-release label. Keycloak's guide also targets revision 01 of the IETF ID-JAG draft, and implementations track different revisions, so Marcus checks which revision his identity provider targets. Only the accepting role is documented for Keycloak, so he plans on another product as the issuer.